**Q: I'm building tooling that knows where a plugin lives on disk. Can it tell Claude Code that location dynamically?**

Claude Code 2.1.229 added a kind of plugin marketplace source for this case, called a `command` source. A local command prints the plugin directory, and Claude Code takes the location from that output. The changelog gives an IDE as an example of such a command.

The directory is re-resolved each session and applied without a restart. If you want Claude Code to use the printed directory in place, set `mode: "link"`.